No SDK call deletes an agent in Managed Agents (beta), and none deletes a Session Thread. For an agent, the available step is permanent: afterward it is read-only, it cannot be referenced by new sessions, and nothing brings it back. Sessions that already exist keep going. That step is `archive`, exposed in Python and TypeScript as `client.beta.agents.archive` for agents and `client.beta.sessions.threads.archive` for threads.